A manufacturer of factory sensors has a C# dashboard and a Go alerting service. Both currently build raw HTTP calls to Claude on Azure by hand, and the maintainer would like a supported client library in each.

Anthropic's client SDKs support Claude in Microsoft Foundry in both languages through Foundry-specific packages. The C# project adds `Anthropic.Foundry`:

```bash
dotnet add package Anthropic.Foundry
```

The Go service fetches the `foundry` package under the `v2` path of Anthropic's Go SDK:

```bash
go get github.com/anthropics/anthropic-sdk-go/v2/foundry
```

Should the Go service authenticate with Microsoft Entra ID, it also needs the Azure Identity library for Go, `azidentity`:

```bash
go get github.com/Azure/azure-sdk-for-go/sdk/azidentity
```

Direct HTTP requests remain a valid way to call Claude on Foundry, so the maintainer can choose either approach for each service.